Overriding an agent's model settings is how a developer on Claude Platform picks the effort level for one session of that agent. This is the route for Managed Agents, where the turn-by-turn technique is unavailable. That technique, called per-message effort, is a Messages API beta: it inserts an effort-only `system` message so that later turns run at a new level. A team building on Managed Agents should plan around the override instead.